**Q: I run two Claude Code sessions side by side. As far as I know they can't talk to each other, so I copy findings between them by hand. Is that the only way?**

It isn't. Claude Code has cross-session messaging, which lets Claude deliver a message from one of your sessions to another. It is meant for sessions you run yourself that need each other's findings in the middle of a task. Suppose your first session makes a change that breaks what the second is building on. With cross-session messaging, the first session can warn the second about that change.